**256 bits is the floor for an AES key in Azure Key Vault**

Any AES key below 256 bits will not pass Anthropic's check when you offer it from Azure Key Vault as a customer-managed encryption key (CMEK). The same outcome follows if the key's type isn't a supported one. Both problems are solved by making a fresh key of a supported type and adding it instead. When type and length are fine but verification still fails, one more thing to inspect is the vault's network rules, checked against the vault settings that Anthropic needs.